In a newsletter editor, a writer asked only for a shorter subject line and got back a reordered issue with a new sign-off. Claude Opus 5 can expand the scope of a task, adding steps that weren't requested or applying its own judgment about what the task should be. For narrow tasks, the developer constrains scope explicitly:

```text
Deliver what was asked, at the scope intended. Make routine judgment calls yourself, and check in only when different readings of the request would lead to materially different work. If the request seems mistaken or a better approach exists, say so in a sentence and continue with the task as asked rather than quietly narrowing, widening, or transforming it. Finish the whole task, and stop short of actions that are clearly beyond what was asked.
```

The model can still mention in one sentence that reordering might help, while delivering just the subject line.